**Can the server read Entra ID app roles rather than groups?**

*Hi all! Some of our long-tenured staff belong to loads of groups, and I heard that causes trouble with single sign-on on self-hosted Claude Managed Agents. Would app roles get around it?*

They would. The trouble is that Microsoft Entra ID omits the `groups` claim from a token when the person belongs to many groups. That person then matches none of the `roles` entries that map groups to server roles.

To use app roles, assign them to people in Entra ID and add this to the issuer entry under `auth.issuers`, so the server reads app roles in place of groups:

```yaml
groups_claim: roles
```

The other fix keeps groups: have Entra ID emit only the groups assigned to the application.